**Study notes: plugins tied to a named data source in Claude for Financial Services**

Three plugins in Anthropic's anthropics/financial-services repository are described together with the data that they work on.

**lseg** is a partner plugin that runs on LSEG data. It adds five capabilities: macro-rates monitoring, options vol, FX carry, swap curves and bond RV.

**sp-global** is the second partner plugin, and its data comes from S&P Capital IQ. It adds funding digests, earnings previews and tear sheets.

**claude-for-financial-advisors** is not marked as a partner plugin. It works on live data from an advisor's own platforms, namely the CRM, portfolio, planning and estate platforms. Its workflows are prospect intake, meeting prep and follow-up, rebalance review, compliance pre-check, and alts and estate briefs.

LSEG appears in the repository in two roles. Besides the lseg plugin, it is one of the providers of a connector, an MCP (Model Context Protocol) server that wires Claude to data. The LSEG connector's URL is `https://api.analytics.lseg.com/lfa/mcp`. Other connector addresses listed alongside it include these:

- PitchBook is reached at `https://premium.mcp.pitchbook.com/mcp`.
- Chronograph is reached at `https://ai.chronograph.pe/mcp`.
- Aiera is reached at `https://mcp-pub.aiera.com`.
- Egnyte is reached at `https://mcp-server.egnyte.com/mcp`.
- Box is reached at `https://mcp.box.com`.

These connectors belong to the core financial-analysis plugin and are shared across the other plugins. A provider may require a subscription or API key for MCP access.